A wedding-planning assistant holds long conversations over the Claude Messages API. To compare effort levels on identical context, its tester starts a conversation at low effort, raises the top-level effort at turn ten, and charges the later turns to the higher setting. The higher setting looks surprisingly expensive.

Part of that expense may be cache loss. Top-level effort shapes the rendered prompt, so changing it mid-conversation can invalidate all or part of the prompt cache, and that invalidation noise lands in the numbers for the effort level being tested. One raw-API probe on a top-tier model saw the full prefix re-billed on 3 of 3 effort switches and on none of 9 same-effort continuations. The per-message form of effort keeps the cache on models and `thinking` settings that accept it. For cost measurement, the tester should run separate sessions, each at one fixed effort throughout.